Some requests don't fit the numeric boxes of the Claude Console's **Request higher limits** form on Claude Models on Google Cloud (Anthropic managed). One selected model may need different token figures from the others, or the organization may want its monthly spend cap raised. Both belong with the use case and reason in **What are you building, and why do you need higher limits?**. For the numbers, approximations are fine, with the dollar forecast entered in whole US dollars under **Expected monthly spend**.